**`user.custom_tool_result` is not sent for denied calls**

`user.custom_tool_result` is the event with which your application returns a custom tool's output to a Claude Managed Agents session. It belongs to calls that were permitted: those whose `evaluated_permission` is `allow`, and those marked `ask` that you then approved. A denied call is outside that group. Your client must not execute the tool for it, and it must not send a result event for it either.